After a debugging session, a backend developer browses the session's files and finds text in a folder meant for attachments, though she never attached anything. She had only pasted a very long stack trace and a server log into her messages.

That is expected in Claude Desktop on third-party (3P), version 20.12914.0 or later. The `uploads/` folder in a session's working directory normally holds copies or hard links of attached files. From that version on, it also holds a copy of each long text that the user pastes into a message. This applies in tasks, and in chats where Claude can run commands.

The files she found are her pasted log and stack trace. They are part of the working directory, so deleting the conversation's session state file and working directory removes them along with the transcript.